**Why the math-proof solo skill writes before it thinks at length**

The math-proof plugin in Anthropic's anthropics/claude-plugins-official GitHub repository includes a Claude Code skill called solo. It has Claude take on one hard mathematics problem itself, inside the current session, without sub-agents and without rounds. The work proceeds in stages, each settled step goes into a notes file, and the run ends with a self-contained proof.md.

The notes file exists because of how a long conversation is divided. The skill explains that the task can span many messages and that each message has a bounded output allowance. That allowance also covers Claude's private reasoning, and the skill describes it as far smaller than a hard problem deserves. A message spent entirely on reasoning, with nothing written, gets cut off. Only written text is guaranteed to carry into the next message, so unwritten reasoning should be assumed lost.

From this the skill derives a rhythm. Early in every message, before any long derivation, Claude is to write its current plan and the precise statement it is attempting to DIR/notes.md, where DIR is the run directory. It then reasons toward the next concrete intermediate result and appends it as soon as it has it. In the skill's words, "Many short written steps beat one long unwritten one."

The notes are meant to hold anything that has been settled: a lemma together with its proof, a reduction, a dead end and the reason it is dead, or the exact statement now under attack. A write does not mark the end of the work, and Claude is told to keep going afterward. After a cut-off message, the instruction is to re-read DIR/notes.md and continue from the last thing written there, never starting over.